**Data sources for a custom tool that performs a risky step**

A custom tool that takes a risky step should draw on your data, not on what the agent sends. In a Claude Managed Agents (beta) session with async tools, where scripts make the tool calls, that means two things. Fill your approval records from the approver, and take the step's values from your own records. A refund tool shows the pattern: it accepts only the refund's ID and looks up the payee.